Selecting **Not copied to your storage** under **Safety Case and Transcript storage** saves only the workspace's **Sealed Safety Data storage** setting. This route exists on Claude Platform for Enterprise Frontier Safeguards (beta), where customer-owned storage keeps a workspace's Sealed Safety Data in an Amazon S3 bucket in your own cloud account. The page doesn't necessarily offer the choice. Contact your Anthropic account team when it's missing.